**Q: Total beginner here, so bear with me. Before Claude edits anything with the text editor tool, how does it actually read my code? And must it take in the whole file every time?**

It reads through the `view` command of the text editor tool (`str_replace_based_edit_tool`) on the Claude API. Claude sends a `tool_use` block, and your application returns what was requested. One `view` call can fetch an entire file, a specific range of lines from a file, or a listing of a directory's contents.

The command has three parameters:

- `command`, which must be `view`
- `path`, the file or directory to look at
- `view_range`, which is optional and holds start and end line numbers

A partial read is therefore possible whenever `view_range` is present. That parameter applies to files only, not directories.